**Q: Network engineer here. We enforce tenant restrictions for Claude. Anything to change before the admins turn on centralized management?**

Yes, and do it before anyone starts setup, because enrollment in centralized management (in beta on Claude Enterprise plans) can complete as soon as setup begins and can't be undone.

Add the parent organization ID, which identifies the company-level organization, to your list of allowed organization IDs in the `anthropic-allowed-org-ids` header. Keep the IDs already in the list. Without the parent ID, parent owners and admins on that network can't manage the parent console at admin.claude.com.

Also check that the list includes the child organizations administered by the person starting setup. If they're missing, setup may fail.